**Is there a reverse mode on the Claude SDK's auto-paginator?**

There isn't. Auto-pagination in the Claude SDKs follows `next_page` and moves forward only. Stepping back is a manual operation: read the `prev_page` cursor from the response and pass it as the `page` parameter on your next request.

```
GET /v1/sessions?page=<prev_page value>
```

Two limits apply. Only `GET /v1/sessions`, part of the beta Sessions API for Claude Managed Agents, returns `prev_page`, so other list endpoints don't give you this field. On the first page the value is `null`, which tells you that there is no earlier page to fetch.